Executing tools on Claude's call, cycling through requests and responses, tracking conversation state, and supplying type safety and validation can all be left to an Anthropic SDK. The beta tool runner covers these four tasks. One caution applies to TypeScript developers: a tool built with `betaTool()` receives Claude's input without a runtime check, and its `run` function should validate the input if that matters. The Zod-based alternative, `betaZodTool()`, comes with Zod validation and needs Zod 3.25.0 or higher.